My Python script uses the Claude API tool runner (beta) with streaming on. One `@beta_tool` function receives entire file bodies, and the stream goes quiet for ages while Claude writes them. Since the schema is generated for me, where would a "don't buffer" setting even go?

It goes in the decorator. Write `@beta_tool(eager_input_streaming=True)` and the Python SDK passes the option through to the tool definition:

```python
@beta_tool(eager_input_streaming=True)
def write_file(path: str, contents: str) -> str:
    ...
```

By default the API buffers and validates each tool parameter before emitting it. The option turns that off for this tool, so fragments stream as they are generated. It is ignored on non-streaming requests. Keep the parameters typed, because `@beta_tool` on a function with typed parameters then validates the input and never runs the function on input that fails.